After tightening the rules for product codes, a warehouse software developer finds that his extraction agent returns nothing. Every run still reports success.

In the Agent SDK, a result with `subtype: "success"` can have `structured_output` set to `None` in Python or `undefined` in TypeScript, and his code should treat that as a failure. One cause is a schema that no output can satisfy, such as a string whose `minLength` is greater than its `maxLength`:

```json
{ "type": "string", "minLength": 12, "maxLength": 8 }
```

When `structured_output` is missing repeatedly with a schema that seems correct, he should look for constraints that contradict each other. If he finds none, he simplifies the schema until outputs validate, then reintroduces the constraints one at a time. A declined request is the other possible cause, shown by a `stop_reason` of `"refusal"`.